`/returns` is a slash command in the private-equity vertical plugin of Anthropic's GitHub repository anthropics/financial-services. It builds IRR/MOIC sensitivity tables, where IRR means internal rate of return and MOIC means multiple on invested capital. The command is defined in `plugins/vertical-plugins/private-equity/commands/returns.md`, and that file's front matter gives both its description and its argument hint:

```
---
description: Build IRR/MOIC sensitivity tables
argument-hint: "[company or deal parameters]"
---
```

According to the hint, the expected argument is either a company or a set of deal parameters.